**Q: My MCP server already authenticates users when they create a basket. If a later call carries a valid `basket_id`, I can trust it, since only the owner ever received it. Right?**

That assumption is unsafe. SEP-2567 (created 2026-03-11) advises that on an authenticated Model Context Protocol server, holding a state handle does not amount to authorization. Handles such as `basket_id` are ordinary strings in tool results, and they end up in chat logs, copy-paste buffers and subagent prompts, so someone other than the owner may present one. The recommendation is to validate the pair `(handle, auth_context)` on every call: when `add_item` or `checkout` arrives, check the handle together with the credentials on that request, not only at creation time. The guidance is non-normative and applies where auth exists; unauthenticated servers get separate advice.